Timing decides whether a tunnel's name or certificate authority (CA) certificate falls under an organization's own key. Take an administrator who creates a Claude Enterprise MCP tunnel and adds its CA certificate during a period when the organization's key is active. Both the name and the certificate get encrypted with that key. The coverage applies only to items added while the key is active, and it comes from the customer-managed encryption keys feature.